**`mcp__plugin_<plugin-name>_<server-name>__<tool>` (Claude Code hooks)**

`mcp__plugin_<plugin-name>_<server-name>__<tool>` is how Claude Code names tools from an MCP server that a plugin bundles. The server segment includes the plugin's name, so a matcher built on the bare server key never fires for them. If `my-plugin` bundles a server under the key `db`, its `query` tool is `mcp__plugin_my-plugin_db__query`, and the matcher below covers all of that server's tools. A handler's `if` field takes the same scoped tool name.

```json
{ "matcher": "mcp__plugin_my-plugin_db__.*" }
```